**Session create rejected on AWS when memory is attached**

A rejection at session create on Claude Platform on AWS is the expected result when a Claude Managed Agents (beta) request pairs a memory store with a `self_hosted` environment, where tools run in your own container. Moving the workload to Claude Models on Google Cloud (Anthropic managed) would not help, as self-hosted sessions there have no memory store support. On either platform, the environment type that takes memory stores normally is `cloud`.